`force=True` is the Python SDK argument that marks a self-hosted Claude Managed Agents work item (beta) `stopped` without waiting for the worker to confirm. Other clients express the same option as follows:

- C#: `Force = true`
- Java and Rust: `.force(true)`
- CLI: `--force`
- Go: `BetaSelfHostedWorkStopRequest: anthropic.BetaSelfHostedWorkStopRequestParam{Force: anthropic.Bool(true)}`

Any tool call already in flight carries on until the worker detects the stop at its next heartbeat.